Writers of an NIH-funded Phase 2 or 3 trial under an Investigational New Drug (IND) or Investigational Device Exemption (IDE) application need set places to describe the product, explain its dosing, and account for its supply. A suggested format puts these under Study Intervention (Section 6): the description goes in 6.1.1, Dosing and Administration in 6.1.2, and Acquisition and accountability in 6.2.1. That format is the file FDA-Clinical-Protocol-Template.md, bundled with the clinical-trial-protocol skill of the healthcare plugin in the anthropics/healthcare repository.